Noor, an engineering manager, counts a dozen Slack threads in one channel where Claude queried AWS this morning, yet CloudTrail shows only a couple of logins, each with a session name she can't interpret. She suspects missing records.

With a Claude Tag AWS role connection, where Claude signs in to an IAM role using a short-lived identity token, this pattern is normal. Each sign-in yields temporary credentials that last 1 hour, and Claude may reuse them for most of that hour across threads in the same channel. Not every request produces an `AssumeRoleWithWebIdentity` sign-in event, so thread counts and event counts needn't match.

The role session name is an opaque ID for the Claude session that signed in. One more thing affects the count: if AWS keeps answering requests with 403, Claude signs in again within about five minutes.